# Briefing: the Meeting SDK iOS Guide in the Zoom plugin

The GitHub repository anthropics/knowledge-work-plugins contains a partner-built Zoom plugin, a Claude plugin for planning, building and debugging Zoom integrations. One of its files, `partner-built/zoom-plugin/skills/meeting-sdk/ios/ios.md`, is the Meeting SDK iOS Guide.

**Scope.** The guide deals with integrating Zoom's Meeting SDK (software development kit) on iOS. Four areas fall within it: initialization and authentication, the default and custom user interface (UI), joining and starting meetings, and in-meeting features.

**Documentation covered.** Under the heading "Validation Snapshot", the guide lists the documentation that its coverage includes:

- setup and get-started pages
- the default UI feature track and the custom UI feature track
- PKCE, start, join and auth material
- FAQ and error-code pages

The same snapshot records an API reference made up of class/protocol maps, file references and member lists.

**Package checked.** Validation was done against a specific local package, `zoom-sdk-ios-6.7.5.33005`. That package comes with `MobileRTCSample` and with sample presenters written in Objective-C.

**Order of work.** The guide's practical advice begins with sequencing. Its first instruction reads "Achieve stable default UI join path first." In other words, a developer should get an iOS app to join a meeting reliably through the default UI before taking on anything else. Host-start, meaning starting a meeting as its host, comes later, and so do advanced features. Both are to be added only after that baseline join path is stable.